**Where does the token for an MCP server go?**

A developer holding a token for a Model Context Protocol (MCP) server will find no place for it in the agent definition, which in Claude Managed Agents (beta) declares servers by name and URL. That omission is intended: it keeps secrets out of definitions that get reused. Credentials are registered ahead of time in a vault, and a session references that vault when it is created, so each session brings its own authentication. This is the two-step configuration of the MCP connector.